# How to Build the Key Financials Quadrant of a Strip Profile

A strip profile is an information-dense company profile used in investment banking pitch books. The fsi-strip-profile skill, from the investment-banking plugin in Anthropic's anthropics/financial-services repository, shows how to fill the bottom-left quadrant of a 4:3 slide with financial data using PptxGenJS.

**1. Choose a native object.** The skill tells Claude always to present financial data as a native PptxGenJS table (`slide.addTable()`) or chart. Plain text prose is ruled out, and so are HTML tables that don't convert properly to PowerPoint.

**2. Draw the header first.** The header is an accent bar in the company's brand color at x 0.3, y 3.7, with a bold 14pt Arial title beside it.

```javascript
slide.addShape(pptx.shapes.RECTANGLE, {
  x: 0.3, y: 3.7, w: 0.08, h: 0.25, fill: { color: 'E31937' }
});
slide.addText('Key Financials & Valuation', {
  x: 0.45, y: 3.7, w: 4.5, h: 0.3, fontSize: 14, bold: true, fontFace: 'Arial'
});
```

**3. Add the table below it.** The header row is bold white text on a '003366' fill, and the figures shown are sample values.

```javascript
slide.addTable([
  [{ text: 'Metric', options: { bold: true, fill: '003366', color: 'FFFFFF' } },
   { text: 'FY24', options: { bold: true, fill: '003366', color: 'FFFFFF' } },
   { text: 'FY25E', options: { bold: true, fill: '003366', color: 'FFFFFF' } }],
  ['Revenue', '$51.4B', '$54.2B'],
  ['YoY Growth', '+6.0%', '+5.5%'],
  ['EBITDA', '$8.9B', '$9.5B'],
  ['EBITDA Margin', '17.3%', '17.5%'],
  ['EPS', '$3.42', '$3.75'],
  ['Market Cap', '$185B', '—'],
  ['EV/EBITDA', '12.5x', '11.7x']
], {
  x: 0.45, y: 4.1, w: 4.3, h: 3.0,  // Below header in bottom-left quadrant
  fontFace: 'Arial', fontSize: 10,
  border: { pt: 0.5, color: 'CCCCCC' },
  valign: 'middle',
  colW: [1.8, 1.25, 1.25]  // Column widths
});
```

**4. Check the result against the first-page checklist.** The financials may appear in a table or a chart, but not both. The same checklist asks for a title section with company name, ticker and industry, exactly 4 equal quadrants below that title, and text written entirely as bullets of at most one line each, with no paragraphs.